Port 8443, a plain `http` scheme, a raw IP address, or a hostname that resolves to a private address will each cause Anthropic to refuse a URL that it must connect to for Claude Platform's Workload Identity Federation. Only `https` on port `443` (explicit or default) at a public DNS hostname is allowed. The refusal is a `400 invalid_request_error` whose message is prefixed with the field name, as in `issuer_url: url must use https scheme`. The validated fields are `issuer_url`, `jwks.discovery_base` and `jwks.url`; a URL that Anthropic never fetches is exempt.